**Q: What goes into an "evaluation dataset" for a prompt? I assumed it was a pile of answers Claude already gave.**

It holds inputs, not Claude's past answers. An evaluation dataset is the collection of inputs that you feed into the prompt being tested so you can check how the prompt performs. The Claude Academy course "Claude with Google Cloud's Vertex AI" illustrates this with a prompt that helps users write AWS-related code. Its dataset entries are task descriptions, for example "Create a Python function to extract the AWS account ID from an ARN". Each description is inserted into the prompt under test, and what Claude returns for it shows how well the prompt is doing its job.